"The path to an AI-native SDLC", published by Anthropic on December 17, 2026, tells organizations to settle two matters before choosing tools. One is whether their teams use Claude directly or through a cloud provider. The other is what must stay inside their network. The reason the authors give for deciding early is that some features depend on the provider. The advice is part of a wider recommendation to review how different features work with the organization's stack.